**"Working with charts, graphs, and slide decks" on direct PDF input**

The Claude Cookbook recipe "Working with charts, graphs, and slide decks", published March 3, 2024, assesses the approach of passing a slide deck PDF straight to Claude through the Claude API. Its code uses `claude-sonnet-5-5`. The recipe calls the approach a great way to get started and says that it offers the best performance for some use cases. Two limitations come with it. A request can hold only a limited number of PDF pages, and multimodal PDFs can cause problems when they are introduced into the embeddings of a RAG (retrieval-augmented generation) system.